**Q: Our commerce platform already offers an MCP server for catalog, cart and checkout. Where does that plug into Claude Commerce Agents?**

A commerce platform's own MCP server for catalog, cart or checkout is called server-side from a backend method. The backend is the interface that a deployment of the anthropics/commerce-agents repository implements over its systems, such as `StorefrontBackend` for the shopping agent.

On Managed Agents, where the agent is hosted, the manifest mounts the platform's MCP server beside the role's server. The role's server is the storefront MCP server for shopping or the merchant MCP server for the back office. The provenance gates, which are among the safety rules that run inside the tool call, stay in front of every write.